**When I have Claude pull FactSet data for a portfolio review, the tickers and metrics are all that goes in the prompt, right?**

Not in Claude Academy's example. The retrieval prompt in its portfolio performance review workflow names the holdings (MSFT, AAPL) and the metrics, and then closes with a sentence about the portfolio itself:

```
These holdings represent 60% of my portfolio with initial investments made in Q1 2024.
```

That sentence tells Claude what share of the portfolio the holdings make up and when the initial investments were made. To follow the pattern, substitute your own share and start date. The example assumes that the necessary integrations are enabled in Claude, and provider data may need a separate subscription or API key.